`end_turn` and `tool_use` are the two stop reasons that make Claude Sonnet 5.6 output usable with structured outputs or strict tool use. Use a JSON output only at `end_turn`, and run tool calls only at `tool_use`, checking this before anything else. Take the JSON from the last `text` block, as an earlier one can contain unfinished JSON. Look values up by key, since field order may differ from the schema. Upgrade to the latest version of your SDK as part of these changes.